# A pairing conversation about an expired sign-in token

Two developers are watching a Ruby script, built on the Anthropic Ruby SDK, that has been sending prompts to the Claude API for some time.

**Mira:** Every call is now failing with an authentication error, and I haven't touched the code.

**Tomás:** How did you authenticate?

**Mira:** I ran `ant auth login`.

**Tomás:** That sign-in stores an access token, and the token expires. The Ruby SDK uses it but won't renew it for you.

**Mira:** Why is the script still alive?

**Tomás:** Look at your loop. It has `rescue Anthropic::Errors::APIError`. The SDK raises a subclass of that class for any 4xx or 5xx response and also when it can't reach the API, so your handler logs each failure and moves on.

**Mira:** How do I get a new token?

**Tomás:** Open another terminal and run this:

```bash
ant auth print-credentials --access-token > /dev/null
```

If the token is expired, or will be within 2 minutes, the command renews it and saves the replacement.

**Mira:** What's the redirect for?

**Tomás:** Sending the output to `/dev/null` keeps the token off your screen and out of your logs.

**Mira:** Then I stop the script and start it again?

**Tomás:** No need. The SDK picks up the new token on the next request that it sends.

**Mira:** And if the command warns that it couldn't renew the token?

**Tomás:** Then you sign in from scratch with `ant auth login`.